**Planning our 2027 roadmap. Could Claude Fable 5.1 get switched off in the spring?**

Not under Anthropic's stated commitment. Retirement of Claude Fable 5.1 (`claude-fable-5-1`) will come no sooner than September 1, 2027, one year after its release on September 1, 2026. Spring and summer of 2027 fall inside that window.

Read the date as a lower bound. "Not sooner than" names the earliest day on which retirement could happen, and it is not an announced shutdown date. For work that extends past September 1, 2027, note that Claude Fable 5.1 already has the status "Active (legacy)" and that Anthropic suggests considering Claude Fable 5.2, the current Fable model.